**Four Zoom MCP tools and what each is preferred for**

The zoom-mcp skill of the partner-built Zoom plugin for Claude assigns each Zoom MCP server tool a job. `search_meetings`, followed by `get_meeting_assets`, handles a search by topic or by what was discussed. `get_meeting_assets` on its own is preferred for inspecting all assets linked to a meeting. `recordings_list` lists recordings by user or date. `get_recording_resource` fetches recording-oriented resources for a specific meeting.